**Q: One of our Workspaces shows a `user_profile_id` in the `anthropic_beta_workspaces` Terraform output. A coworker says that means all inference calls through it must name that profile. True? Also, are there rules for Workspace tags?**

Your coworker is right. In the Anthropic Terraform provider, `user_profile_id` is the ID of the user profile attached to the Workspace, or null if it has none. Every inference request through a Workspace that has a user profile must name that profile.

As for `tags`, they are user-defined key-value pairs, exposed as a map of strings. The naming restriction is on the keys, which may not begin with `anthropic`. Both attributes are read-only in this data source and appear on each entry in `items`.